**Q: Our Claude Enterprise MCP tunnel has several routes. Do I have to list every hostname in the server certificate I issue, or is there a shortcut?**

Either approach meets the requirement. The certificate's Subject Alternative Name must contain one of the following:

- A DNS name for each route's hostname.
- The wildcard `*.<your-tunnel-domain>`, which covers all routes.

The wildcard is the shortcut: replace `<your-tunnel-domain>` with your tunnel's domain, and that single entry covers every route on the MCP tunnel. If you list names individually, every route's hostname needs its own DNS name, so a certificate that leaves one route out doesn't meet the requirement. This rule applies only when you issue the server certificate yourself.